Credit usage, per-account ARR (annual recurring revenue), momentum indicators and drill-downs made up a book-of-business dashboard built by one Anthropic account executive, and his manager turned to the same dashboard to view all the reps on her team. Anthropic reported this alongside other results: development that had taken weeks took hours, non-technical staff produced interactive dashboards with no ticket filed, and an alert about a moving metric came with its likely driver. Anthropic gave these as the impact of its finance and strategy team's work with Claude Cowork.